`allowed_domains` lists that have nothing in common disable a web tool in practice within a multiagent Claude Managed Agents session. Allow-lists of the coordinator and its roster agents intersect, and disjoint lists leave no permitted host. The tool remains available, and its description tells the model about the situation, but each call fails with `url_not_allowed`. To avoid this, keep every roster agent's allow-list inside the coordinator's allow-list.